**How do I read the before and after versions when a plugin's served version changes?**

*I'm new to the Compliance API. Some `claude_plugin_served_version_updated` records show the same ID twice, and others have no "before" value at all. Should I throw those out?*

Keep them, because both shapes are valid. `to_plugin_version_id` is the served version after the update and is a required field. `from_plugin_version_id` is the served version before the update, and it is optional.

Identical IDs in the two fields mean that the update kept the served version as it was. An unset `from_plugin_version_id` means that the plugin had no served version beforehand. Code that parses these activities from `GET /v1/compliance/activities` should therefore accept a missing or null "from" value, and should compare the two IDs before reporting that the version switched.